A public health outreach worker keeps a text file with his department's shade of teal, its accent color, and its typeface names. Each time he asks Claude for a flyer or a presentation, he pastes the whole list into his message.

Claude Desktop for Claude for Government has a feature meant for this need. To give Claude a brand's colors and type to use, he adds a design system on his computer. The design system is how Claude gets the department's colors and type for Design and Slides, the feature in which he asks for a design (a poster, mockup, or web page, for example) or a slide deck.

Design and Slides are in beta and need Claude Desktop 6.6395.0 or later. They are off until his administrators turn them on.